Comment threads have settled on a Model Context Protocol (MCP) proposal, and the maintainer acting as its sponsor believes it is ready for a formal decision. Two people have steps to take for this Specification Enhancement Proposal (SEP).

The sponsor, meaning the person who acts for the sponsoring group, first verifies that the sponsorship decision and the prior discussion are linked in the pull request description, then sets the status to `in-review`. The WG Lead (the working group's lead) or the sponsoring Core Maintainer submits it to the SEP review queue:

```
https://voting.modelcontextprotocol.io/p/seps
```

Timing is then up to the release managers, who schedule reviews during the release cycle's review window. The author and the sponsor may present the proposal.